**The message literally says "temporarily," so a Compliance API captured content 503 always clears by itself, doesn't it?**

Usually, but not always. "Captured content is temporarily unavailable. Try again shortly." means a local session's transcript content can't be returned right now (local sessions run on users' machines), and most of the time that passes.

The exception is an organization that uses customer-managed encryption keys. There, `GET /v1/compliance/apps/sessions/local/{session_id}/messages` returns this same 503 for every page containing content that the key cannot decrypt. Examples include a key that you disabled, revoked, or destroyed, and a key that cannot be reached. In that situation the error lasts for as long as the key is unusable. If it keeps recurring for such an organization, stop reading its transcripts and check the key's status in your key management service.